**Seeing SCIM provisioning in the compliance activity feed**

Users provisioned through SCIM leave a trail in the activity feed of the Claude Compliance API. Provisioning a user is logged under the name `scim_user_created`, a later update under `scim_user_updated`, and deletion under `scim_user_deleted`. To review only SCIM events, call `GET /v1/compliance/activities` with those names in `activity_types[]`, and keep paging until `has_more` is `false`.

```
GET /v1/compliance/activities?activity_types[]=scim_user_created&activity_types[]=scim_user_updated&activity_types[]=scim_user_deleted
```